An event containing `"class_uid": 3004, "category_uid": 3, "activity_id": 1, "type_uid": 300401, "severity_id": 1` is what an `attested` action turns into under Anthropic's mapping of Compliance API activities to Open Cybersecurity Schema Framework (OCSF) 1.6.0. The first two numbers are fixed, and they place the event in the Entity Management class and the Identity & Access Management category. Your pipeline sets them on every activity of type `org_security_control_attestation_updated`.